**`url` in place of `base64` in a Claude API image source**

`url` is one of three source types for an `image` content block in the Claude API, next to `base64` and a Files API `file_id`. Choosing it points Claude at an image hosted online, so the image data is not embedded in the request body. It works while the organization setting **Allow images and PDFs by URL** is on, which is the default; an organization admin is able to switch it off. Amazon Bedrock and Claude Models on Google Cloud (Google managed) accept base64 sources only.